# Recurring meetings in Claude for Outlook

Claude for Outlook can make a meeting repeat when the organizer opens it for editing and asks. A new invite, a saved meeting, or a whole series all qualify, while all-day events are not supported. Claude lists the pattern, dates, time, and time zone it will set, then waits for the user to allow the change. Nothing is saved or sent until the user clicks Save or Send in Outlook. The add-in is generally available on Pro, Max, Team, and Enterprise plans and through third-party platforms, not on Free.